An entry in `disabledBuiltinTools`, the blocked-tool list of Claude Desktop on third-party (3P) deployments, has a required `tool` string and an optional `surfaces` array. `surfaces` names where the block applies: `claude` or `code`, the two parts of the app, or both when omitted. Only `WebSearch` and `WebFetch` can have surfaces, and any other tool is blocked everywhere. Older versions ignore an entry with surfaces and leave its tool on. If every entry has surfaces, they turn every tool off, so keep one plain entry, such as `mcp__none__none`, a name that no tool has.

```json
{ "tool": "WebSearch", "surfaces": ["code"] }
```